The portfolio skill (`/ip-legal:portfolio`) in the ip-legal plugin of Anthropic's claude-for-legal repository does not decide whether to renew an asset. It treats renewal as a business call that turns on whether the mark is still in use, whether the patent is still valuable, and whether the domain still matters. The skill surfaces the deadline and the cost, and the decision is left to the business and the attorney.